Signing in to Google Cloud once seemed like enough to the developer of a beekeeping-advice app. His terminal tests use cURL and his application uses the Anthropic SDK, and he can't tell which login command serves which.

Claude Models on Google Cloud (Google managed) takes Google Cloud credentials, and the two calling methods obtain them differently.

The SDK client uses Application Default Credentials. Setting those up may require:

```bash
gcloud auth application-default login
```

A cURL request can use an access token printed by the gcloud CLI. That command draws on the CLI's own login, so the login has to come first:

```bash
gcloud auth login   # or: gcloud init
gcloud auth print-access-token
```

Since he works both ways, he prepares both sets. The identity behind them also needs an IAM role with the `aiplatform.endpoints.predict` permission, such as Agent Platform User (`roles/aiplatform.user`).